One argument against running the whole test suite on every pull request comes from PR size. Daily CI job counts at Anthropic went up partly because changes were arriving in smaller, finer-grained PRs, which was the form Claude preferred when working on Anthropic's code. Sachin Malhotra made this observation on September 14, 2026 and counted it as a further reason to be selective about tests. It appears in his account of scaling Anthropic's test impact analysis service, the system that does that selecting.